Addepar, as described in the alts-brief skill of Anthropic's Claude for Financial Advisors plugin, shows public and private holdings in one view, with lookthrough into the underlying holdings of private funds. It names the funds it holds, classifies them by strategy and vintage year, and is the path for capital calls, cash coverage and reconciliation. The skill warns that commitment and unfunded figures may come back empty from Addepar. Claude is told to take those figures from another alternatives platform that returns them, or to mark the cells, rather than report a zero as though the household had no commitment.